**Q: I'm new to administering Claude and I'm making an inventory of what we have. What actually lives inside each type of organization?**

The contents differ by type, with members being part of both.

A Claude Enterprise organization, used for Claude apps such as claude.ai, holds members, chats, projects, and files.

A Claude Console organization, used for building with the Claude API, holds members, service accounts (identities for programs instead of people), Developer API keys (the keys that call Claude), and workspaces. Its workspaces are the default one plus any others you add, and they hold things like files, batches, and limits.

For your inventory, look for chats and projects on the Enterprise side, and for Developer API keys, service accounts, and workspaces on the Console side.